**The dangerous-rm check in Claude Code 2.1.281**

Claude Code's dangerous-rm check flags risky `rm` removals. Version 2.1.281, dated September 23, 2026, extended it to cover three more kinds of target. The first was a shell variable followed by a top-level directory name. The second was a variable derived from the working directory. The third was a target made only of backslashes. These were additions, so the check flagged them on top of the removals it already caught.